Lena manages a food truck and uses Claude mostly on her iPhone between orders. She wanted to adjust how the app looks, but the directions she remembered said to click her name in the lower left corner, and she couldn't work out how to follow them on the phone.

Claude for iOS has its own route in the refreshed look. Lena opens the side menu first. From there she taps the gear to open Settings; the thing to tap may be her initials or photo instead of a gear. Inside Settings she taps "Appearance," which is where "Response font" lets her choose "Anthropic Sans" or "Anthropic Serif." If Appearance isn't there, "Response font" is on the main Settings list.